Reviewing a refactor, Lena noticed that Claude Code had rewritten several configuration files through shell commands. The result of each command told her little about which lines had moved, so she kept a second terminal open to compare the files herself after every step.

Claude Code 2.1.269 (September 11, 2026) addressed this in the Bash tool, the tool that Claude uses to run shell commands. The release added a diff, a listing of what changed, for the files that a Bash command modified, and placed it in the Bash tool result. The diff applies when the Bash tool handles file edits.

The setting that controls it is `bashEditDiffEnabled`. With that diff in the tool result, Lena can read what a command changed in the same place as the command's outcome. She needs version 2.1.269 or later, which `claude --version` confirms.